Who can put an API key on a shared Claude Code cloud environment as a network secret? On Team and Enterprise plans, that task belongs to Owners. At claude.ai/admin-settings, an Owner goes to the **Cloud environments** page, opens the shared environment, and chooses **Network secrets** to add or delete entries. Other members need to request the secret from an Owner, though on an environment of their own they get a shorter **Add secret** form. Those limits apply to the Admin role and the User role.